The gateway in front of a restaurant menu-costing agent measures the size of each outgoing request, and the developer uses the sum to guess how much of Claude's allowance is gone. The agent, on `claude-sonnet-5-5`, resends its full conversation after each supplier-price lookup.

Request size is the wrong gauge for task budgets (beta, header `task-budgets-2026-03-13`), which give Claude an advisory token countdown for an agentic loop. Payloads grow with resent history, whereas the budget falls only by generated tokens and content Claude has not seen. In Anthropic's three-request example, payloads went from about 20 to about 7,800 to about 13,000 input tokens, roughly 20,820 altogether. The budget was charged 5,000, 6,800 and 7,200 tokens, which is 19,000.

The gateway's sum should not be fed into `task_budget.remaining`. For a loop that resends uncompacted history, omit that field, set a generous `total`, and let the model regulate itself against the server's countdown.